Jamal, a data engineer, expected to find copies of a new Anthropic workspace's conversations in his team's storage, along with any safety findings about them. Nothing has arrived, and the Terraform definition never mentioned it.

Copies are controlled by `inference_data_privacy.transcripts_storage` on `anthropic_beta_workspace` in the Anthropic Terraform provider. It sets where copies of the Workspace's transcripts and its cases (Anthropic's safety findings about those transcripts) go. `internal` means no External Storage, so no copies are made, and a new workspace gets `internal` when the argument is left out; an existing workspace keeps its value. `external` sends the copies, once the attach takes effect, to the External Storage that `external_storage_id` names. Anthropic must first have enabled the organization for External Storage.

```terraform
betas = ["efs-2026-10-01"]
inference_data_privacy = {
  transcripts_storage = {
    external = { external_storage_id = "estrg_..." }
  }
}
```